The maker of a podcast fact-checking tool wants Claude to look up claims on the web without every old search page piling up in the conversation. She has added a trimming setting to her request body and wants to know what else the call needs.

On Claude Platform this is context editing, which removes selected content from a growing conversation history. It is in beta, so each API request has to carry the beta header `context-management-2025-06-27`. The beta covers two kinds of clearing: tool result clearing and thinking block clearing. In the Python SDK, the header value goes in `betas`:

```python
response = client.beta.messages.create(
    model="claude-opus-5-6",
    max_tokens=4096,
    messages=[{"role": "user", "content": "Check the rainfall figures quoted in this episode"}],
    tools=[{"type": "web_search_20250305", "name": "web_search"}],
    betas=["context-management-2025-06-27"],
    context_management={"edits": [{"type": "clear_tool_uses_20250919"}]},
)
```

This request turns on tool result clearing with every other option left at its default value.